Claude Haiku 3.5 and Claude Haiku 3 both changed status on February 19, 2026, in different ways. Claude Haiku 3.5 (`claude-3-5-haiku-20241022`) was retired, so requests to it on the Claude API returned an error, although it remained available on Amazon Bedrock and Google Cloud. Claude Haiku 3 (`claude-3-haiku-20240307`) was only deprecated that day, with retirement scheduled for April 20, 2026. Anthropic recommended Claude Haiku 4.5 as the replacement for each of them.